While designing a screenplay-drafting app, a developer wonders about the gap between two calls. If Claude stops halfway through act two and finishes hours later, what must her app keep, and does the wait mean extra stored data?

Resumable Messages, in beta on the Claude API with the `resumption-2026-10-08` header, handle this through a resumption token that the API returns when it pauses a turn. The client holds that token. For this reason, under zero data retention (ZDR), a pause adds no retention. The model's own data retention requirements still apply.

To resume later, her app keeps the request, the complete blocks, the latest `container` ID if one exists, and the last token. The token expires after 24 hours. Keeping any incomplete text is also wise, in case the app has to continue without a token.